First download everything, then throw away rows that weren't processed in the US, then total what remains per model: that is the three-step routine in a crossword-hint app's reporting notebook. Its developer asks whether Claude Platform can do the narrowing and the splitting together.

It can, because a single request to `/v1/organizations/usage_report/messages` in the legacy Usage and Cost API accepts filters and groupings side by side. A filter decides which usage is included, and a grouping decides how it is divided:

```bash
curl "https://api.anthropic.com/v1/organizations/usage_report/messages?\
starting_at=2026-02-01T00:00:00Z&\
ending_at=2026-02-08T00:00:00Z&\
inference_geos[]=us&\
group_by[]=model&\
bucket_width=1d" \
  -H "anthropic-version: 2026-10-21" \
  -H "x-api-key: $ANTHROPIC_ADMIN_KEY"
```

Here `inference_geos[]=us` keeps the `us` geo only, and each day's results are split by model. This API supports Claude Console organizations; the beta Usage and Cost Analytics API is meant for new integrations.